Gareth supports a translation agency whose laptops receive Claude Desktop settings from a central server. He pushed a new gateway address from that server, yet it takes effect only for translators who have approved it, and he wants to know why.

Claude Desktop on 3P (third-party inference) marks `inferenceBedrockBaseUrl`, the Bedrock base URL for VPC endpoints or gateway proxies, as requiring consent. A value delivered by a bootstrap server, which hands configuration values to the app, applies only after the user approves it. The exception is when machine-scoped device management set that server's address. The `trustBootstrapDelivery` key overrides this default. Gareth can also avoid the approval step by choosing another channel: a value set in an MDM profile, the local configuration file or the Enterprise Admin Console needs no approval.